Gustavo, an IT administrator, edited the company-wide rules for Claude Code late on a Friday and left a stray character in the document. On Monday none of the rules seemed to apply, including ones that he hadn't touched. A developer sent him the warning:

```
Managed settings document could not be parsed as a JSON object; none of its settings are in effect. Fix or remove it.
```

Managed settings are the Claude Code settings that an organization sets for its users. Claude Code needs the document to parse as a JSON object. When it doesn't, the failure is total: every setting in that document is out of effect, not only the line with the mistake. Gustavo has two options, both named in the message. He can repair the document so that it parses as a JSON object, or he can remove it.